**Q: Suppose the Claude Security plugin doesn't give me a patch for a finding. Am I left with nothing, or does it tell me why and what to try?**

You get an explanation. In `patches.json`, the fix record of the Claude Security plugin for Claude Code, units with status `declined` or `skipped_stale` carry `decline_reason`, a sentence the user can read on why no patch was written. A `declined` unit may also carry `recommendation`, which is optional and holds the report's original fix recommendation so the user still has it. For a path traversal finding, it might read:

```json
"recommendation": "Resolve the requested path against the attachments root and reject anything outside it before opening the file."
```